A product manager at a logistics startup runs a weekly working session on Google Meet. Questions come up mid-call, and the shared document the team means to write never gets started until days later. He wonders whether an assistant could help during the call itself, beyond keeping minutes.

Claude Meetings, which Anthropic released in beta on November 12, 2026 for Claude Team and Enterprise plans, covers three kinds of work once Claude is added to a Google Meet call. Claude writes notes, answers questions, and builds docs live with the team. The document he keeps postponing could be drafted while the group is still talking. One limit applies when people from outside the organization attend: on calls with outside guests, Claude takes notes but doesn't reply in the call chat.